A260 and A280 readings share one Allotrope Simple Model (ASM) field, `absorbance`, recorded with wavelength, while the 260/280 ratio has its own field, `a260_a280_ratio`. From the same spectrophotometer output, `pathlength` receives Pathlength, `mass_concentration` receives Concentration, and `sample_identifier` receives Sample Name. The Bio-Research plugin's instrument-data-to-allotrope skill lists these five pairings in its field classification guide as the mapping for the NanoDrop.